**What if all the models in my retry list refuse?**

*Question:* I have a hand-written fallback loop on the Claude API. Suppose nobody answers. What am I holding when the loop finishes, and what does my user see?

**Answer:** You're holding the last refusal. When each model in the list declines, the loop runs out and the final response still has `stop_reason` equal to `refusal`. Your application then displays a message of its own. In Python, test for it after the loop:

```python
if response.stop_reason == "refusal":
    print("Sorry, this request couldn't be answered.")
```

With a list of `claude-haiku-5-5` followed by `claude-sonnet-5-5`, the refusal that stands in this case is the one from Claude Sonnet 5.5.